The retry setting in Anthropic's Python async tool loop tutorial for the Claude Messages API allows 10 retries, against an SDK default of 2:

```python
client = anthropic.Anthropic(max_retries=10)
```

Those retries usually take under a minute, or longer when the API says how long to wait. If the final one fails, or the error is one that the SDK doesn't retry, the loop ends and its cleanup stops the background work. Work that must outlast this needs extra handling: catch overload and connection errors, then resend the request while calls are running, with a delay and a limit.